The `linkedin-ads-budget-bidding` skill, part of the LinkedIn Ads Optimizer – Automations.app plugin in the Claude marketplace, reviews LinkedIn Ads budgets, pacing, bid strategy, frequency and cost tradeoffs. Its listing attaches two limits to that review: the skill does not change spend, and it does not forecast unsupported outcomes.